**Any sample server code to start from?**

I want to build a Claude connector and learn best from working examples. I write both TypeScript and Python. A pointer to the actual spec would help too.

**Answer:** Both languages are covered. The Model Context Protocol (MCP) SDKs contain server implementation examples:

* TypeScript SDK: github.com/modelcontextprotocol/typescript-sdk
* Python SDK: github.com/modelcontextprotocol/python-sdk

The protocol specification is at modelcontextprotocol.io. Keep in mind that these resources cover the MCP protocol itself rather than Claude's client. Claude implements a subset of the MCP specification, with its own callback URL and its own size and timeout limits, so check your design against what Claude supports as well.